Liam set a personal preference in Claude Code that works in every repository except one. In that repository, a different value keeps winning, and he can't see why.

The explanation is how Claude Code merges settings across its four scopes: managed, user, project, and local. Managed settings apply first when they are present. Among the other three, the closer scope overrides the broader one, in the order local, then project, then user.

Liam's preference lives at user scope, the broadest of those three, so a project or local value for the same key overrides it. If the repository's project settings are responsible, a local-scope value would override them in turn. Running `/status` in a session shows which settings sources are active and whether managed settings are in effect.